The `model` option of `callAgent`, the listener method that prompts Claude in the TypeScript email-agent demo of Anthropic's claude-agent-sdk-demos repository, takes a short name that is translated to a fixed model ID. The demo's Listeners Specification was written for older Claude models dated 2024 and 2025, and its mapping reflects that:

```typescript
const modelMap = {
  opus: "claude-opus-4-20250514",
  sonnet: "claude-sonnet-4-20250514",
  haiku: "claude-3-5-haiku-20241022"
};

const model = modelMap[options.model || "haiku"];
```

With no `model` given, `haiku` is used.